Tomasz, a support engineer, has just received a laptop with Claude Desktop on third-party (3P). He attaches his notes folder and his scripts folder without trouble, but when he tries to attach `~/.ssh` in the Claude tab to tidy his host entries, the app refuses. He asks his administrator which rule is blocking him, and the answer is that no folder rule has been configured.

This is the behavior when `allowedWorkspaceFolders`, the managed configuration setting that restricts which folders users can attach to a session, is left unset. Users can attach folders that they have OS-level access to, as in standard Claude Desktop. The Claude tab still refuses protected folders, such as `~/.ssh` and the app's own data folder, even though Tomasz's operating system account can open them.